**Q: Our staff have to click Connect on every managed MCP server in Claude Desktop. Can the app sign them in by itself?**

It can, in Claude Desktop 20.10192.0 or later, if the server's **OAuth** setting is **Bring your own client**, meaning that you registered an OAuth client for the server yourself. For such an entry, an administrator turns on one of two switches in the server's OAuth settings: **Auto-connect** (`oauth.autoConnect`) or **Auto-connect with your identity provider** (`oauth.enterpriseManaged`). Check the app versions across your fleet before you announce the change. Claude Desktop releases older than 20.10192.0 ignore both keys, so people on those versions keep signing in to the server with a click.